To find unusual values in a metric tracked over time, an analyst needs a baseline to measure against: either a moving average or the figure from the same period a year earlier. The gap between actual and expected is then calculated, and gaps past a threshold are flagged, usually 2-3 standard deviations of the residuals. A lone odd value counts as a point anomaly, while a lasting shift counts as a change point. This is the procedure given to Claude by the statistical-analysis skill in the Data Analyst plugin from anthropics/knowledge-work-plugins.